People in an organization that uses Workforce Identity can't sign in after updating unless an admin has first registered, with the identity provider, the redirect address ending in `/gateway-sign-in/callback`. This requirement comes with Claude Code 2.1.345. In that release, organizations managed in Anthropic's Enterprise Admin Console received sign-in through `/login` in place of gcloud or az, using Workforce Identity on Vertex AI and Microsoft Entra ID on Foundry.